**`input_json_delta`: tool input as string fragments**

`input_json_delta` is the delta type used when the Claude Messages API streams a `tool_use` content block, the block in which Claude asks for a tool to be run. It appears inside `content_block_delta` events. The tool's input does not come as a finished object. Each delta has a `partial_json` value that is a partial JSON string and can stop in the middle of a word:

```json
{"type": "content_block_delta","index": 1,"delta": {"type": "input_json_delta","partial_json": "{\"location\": \"San Fra"}}
```